**Q: A colleague calling the Claude API from a different Workspace can't see the batch I created. Who can access a batch, and can an admin restrict downloads?**

That behavior is by design. The Message Batches API keeps each batch and its results isolated inside the Workspace in which it was created. Access is limited to API requests made in that same Workspace and to users who have permission to view Workspace batches in the Console. Your colleague needs one of those two routes.

Downloads can be restricted as well. Downloading batch results in the Console can be switched off for the entire organization or for individual workspaces.